Priya runs operations at a software company whose people are spread across several countries, all managed through one workforce platform. She already uses Claude for drafting and planning, and she wonders whether she can act on her team's records from inside that same conversation.

Her company's platform is Deel, and Deel is listed in the plugins section of the Claude marketplace under the tagline "Manage your global workforce, right in Claude." The plugin connects Claude to a user's Deel account, so that the user can take action across their entire global workforce from within Claude.

To set it up, Priya opens the listing at claude.com/marketplace/plugins/deel and selects "Add to Claude", which opens in a new tab. Deel's listing says that requests to the connected account are made in natural language.